Knowledge, as Claude Academy's AI Capabilities and Limitations course uses the word, means what an AI model was exposed to during training and only that. Two sources that people rely on are missing. The model does not browse the web in real time by default, so it is not looking things up as it answers, and it has no lived experience of its own to recall.